**Clarifying questions and defaults in `k12-lesson-plan-creation` for ELA**

The `k12-lesson-plan-creation` skill for Claude for Teachers tells Claude to ask when key information for an English language arts lesson is missing, in this priority order:

1. Grade level, if missing
2. Topic or text, if missing
3. Lesson type for K–2, if the standard doesn't clarify it
4. State, if not inferrable

Claude infers everything else. Three defaults apply silently: a length of 45–60 minutes (45 minutes allowed for K–2), universal access design, and the CCSS standards framework, which a detected state's framework overrides.